Taking back file edits that Claude made in VS Code starts with finding the right message in the Claude Code extension's chat panel, namely the one you sent before the edits happened. Hovering over it gives access to a curved arrow button, and clicking that button offers **Rewind code to here**. This is rewinding with checkpoints. It doesn't reverse everything, and it can also overwrite some things.